A bootstrap endpoint, in the Claude Office add-in, is an HTTPS GET handler hosted by the admin. At startup the add-in calls it with the user's Entra token, and the handler answers with JSON for that user. The response overrides both the manifest params and the extension attrs (per-user attributes held as flat strings) for the user in question. It is the route for structured config, such as `mcp_servers` and `skills`, which flat string attributes can't carry.